**Four levels between fully visible and gone**

Felix has collected many saved routines in Claude Code. Some Claude should know in full, some it rarely needs, some are for him alone, and one is obsolete. He assumed the choice was keep or delete.

The `skillOverrides` setting is finer than that. Each key is a skill name, and each value is one of four states:

| Value | Listed to Claude | In `/` menu |
| :- | :- | :- |
| `"on"` | Name and description | Yes |
| `"name-only"` | Name only | Yes |
| `"user-invocable-only"` | Hidden | Yes |
| `"off"` | Hidden | Hidden |

Felix sets the rarely needed skills to `"name-only"`, his personal ones to `"user-invocable-only"` and the obsolete one to `"off"`. The rest need no entry, because a skill absent from `skillOverrides` counts as `"on"`. Skills from marketplace-installed plugins are unaffected and are handled in `/plugin`.